**Typed `/effort ultracode` in Claude Code's agent view and it wasn't accepted. Isn't that a valid effort level?**

The dispatch input, where you enter new tasks in agent view, doesn't take that value. There, `/effort` accepts five levels: `low`, `medium`, `high`, `xhigh`, and `max`. For example, `/effort high` makes the sessions you dispatch afterward start at high effort. The command requires Claude Code v2.1.299 or later.

To start background sessions in ultracode, set it when you open agent view from your shell:

```bash
claude agents --effort ultracode
```

An effort level picked with `/effort` stays with that agent view window and isn't saved to a settings file, and `/effort default` undoes it. Agent view is in research preview, so its interface may change.